**`param.NullStruct`, `Optional.empty()`, `Nullable::Null` and the other null-budget forms**

These constructs are how individual SDKs express `"budget": null` in a Claude Managed Agents (beta) session update, which strips the session's spend cap. The result is identical in every language and irreversible: that session cannot be given a budget again.

- Go: `Budget: param.NullStruct[anthropic.BetaManagedAgentsBudgetLimitParam]()`
- Java: `.budget(Optional.empty())`
- Rust: `.budget(Nullable::Null)`
- TypeScript: `budget: null`
- C#: `Budget = null`
- Ruby: `budget: nil`
- PHP: `requestOptions: ['extraBodyParams' => ['budget' => null]]`
- CLI: `--budget null`